An invoice-extraction service written by Felix sends a structured output format and a forced tool choice on every request. He added a summarizing step with the `compaction` param (beta `compact-2026-09-04`), reused his usual params, and the Claude API would not accept the request.

A compaction request yields only the compaction block, never a reply, so params that only shape a reply are not accepted with it. These are `stop_sequences`, a `tool_choice` that forces a tool (`any` or `tool`), and `output_config.format` or the deprecated `output_format`. The `output_config.format` of any entry in `fallbacks` counts as well. The API also doesn't accept `compaction` together with `context_management`.

With direct requests, Felix has to leave those params out of the compaction call. The Anthropic TypeScript SDK's tool runner does it for him: after `runner.compactBeforeNextTurn()`, it omits them from the compaction request and sends them again afterwards.